**`pwsh.exe` and `powershell.exe` in Claude Code**

`pwsh.exe` is the executable that Claude Code auto-detects on Windows for PowerShell 7+, and `powershell.exe`, for PowerShell 5.1, is the fallback. Once the PowerShell tool (a preview feature for running PowerShell commands natively) is enabled, PowerShell is treated as the primary shell in the Claude Code session. The Bash tool stays available for POSIX scripts as long as Git Bash is installed.